**Finding which project threads need attention**

After leaving a Claude Code project (public beta) to run several tasks in parallel, you come back wanting to know what is still working, what is ready for review, and what is waiting on you. Each task runs in a thread, its own worker session, and one view groups every thread under states like those three. That view is the Overview pane, and it is where to look for a thread that needs your answer.